**What a closed call does and doesn't guarantee**

A closed call is one for which the server has written an error result, in a Claude Managed Agents (beta) session with async tools. Answering it changes nothing about the call, although the thread can still go `running` and then idle again. A close is also no safeguard in a self-hosted sandbox. A worker there can still run the call, such as when it next claims the session, so don't rely on the close to prevent an action.